`seen.add(event.id)` runs only for events whose `processed_at` is set in the Claude Managed Agents (beta) TypeScript reference custom tool loop. It belongs to the filter at the top of `track(event)`, the loop's event handler:

```typescript
if (!("id" in event) || seen.has(event.id)) return;
if (event.processed_at) {
  seen.add(event.id);
} else if (event.type === "user.tool_confirmation") {
  return;
}
```

Events without an `id`, or with an ID already seen, are ignored. Unprocessed events still get handled, with one exception: an unprocessed `user.tool_confirmation` is only queued, and the server can still drop it.